Activity in Claude Science is reported per user and per day in the Claude organization Analytics API, in the same way that Claude.ai activity is reported through `AnalyticsChatMetrics` and Claude Code activity through `AnalyticsClaudeCodeMetrics`. The object carrying a single user's Claude Science activity metrics for a given day is named `AnalyticsScienceMetrics`.